**Per-signal OTLP variables in Claude Code managed settings**

A per-signal variable such as `OTEL_EXPORTER_OTLP_LOGS_ENDPOINT` applies to one of Claude Code's OpenTelemetry signals only. Placed in managed settings by an administrator, it routes that signal to a different collector:

```json
{
  "env": {
    "OTEL_EXPORTER_OTLP_LOGS_ENDPOINT": "http://localhost:4318/v1/logs",
    "OTEL_EXPORTER_OTLP_LOGS_HEADERS": "Authorization=Bearer token"
  }
}
```

A per-signal credential, like the headers entry above, has a further effect on v2.1.217 or later: Claude Code removes the developer-set endpoint for that signal. These rules don't apply to sessions that export to the Enterprise Admin Console's collector.